An `instructions` string placed beside `"type": "summarize"` in the `compaction` parameter swaps out the summarization prompt for on-demand compaction, the Claude API beta (header `compact-2026-09-04`) in which Claude returns a summary of the conversation in place of a reply. The replacement is total: a non-blank value, up to 16,384 characters, takes over from the API's own prompt and isn't added to it. A request that omits the field is summarized with the API's built-in prompt.

```json
{
  "compaction": {
    "type": "summarize",
    "instructions": "Summarize this trip planning conversation. Keep every confirmed date and city. Do not call tools; respond with the summary text only."
  }
}
```